**Q: Why can't my MCP server just name the exact model it wants in a sampling request and get it?**

The client runs the model, and it may use a different AI provider than the one you have in mind. It might not have access to the model you name, or it might prefer another provider's equivalent. For that reason, Model Context Protocol (MCP) Sampling, where a server requests a completion through the client, uses a preference system. The server states abstract capability priorities (`costPriority`, `speedPriority` and `intelligencePriority`) and can add optional model hints. The client then picks from its available models.

Sampling is deprecated as of protocol version `2026-07-28`. New implementations SHOULD NOT adopt it, and existing ones SHOULD migrate to integrating directly with LLM provider APIs.